**Seeing the review cases Anthropic has sent about flagged messages**

An administrator who wants one list of compliance review cases across all organizations within reach of a key can get it from the Claude API. The result covers each reachable organization, and the default order puts the most recent case at the top. The credential for this is an Admin API key with the scope `read:compliance_review_cases`. The endpoint that does the job is in beta and is named List Review Cases:

```
GET /v1/compliance/review/cases
```